**I'm new to this. How does someone become an affiliate in a Hermoso program, and what do they actually receive?**

An affiliate is a person who earns commission on sales, and that is how Hermoso affiliate programs pay, according to the Hermoso Creators & Affiliates plugin listing in the Claude marketplace. Joining starts on a public page, where anyone can apply. Applying is not the same as being accepted, though: the listing ties the tools to approval. Each approved affiliate gets two things, a code and a tracked link. This differs from Hermoso's creator campaigns, which pay creators for their posts and not for sales.